**Mobile browsers and the Zoom Meeting SDK for Web**

Mobile browsers on iOS and Android have five known limitations when running the Zoom Meeting SDK for Web, according to the browser-support reference in the Zoom plugin for Claude (`anthropics/knowledge-work-plugins`):

- No screen share sending
- No virtual backgrounds
- No whiteboard editing
- No Stay Awake feature
- No remote control

The reference gives one list for both platforms, so each of these gaps applies to iOS and Android alike.